For a property-listing writer deployed on Kubernetes, the cluster-signed token file is already mounted in the container. The developer now asks how the app learns where that file is and which Anthropic identity to request.

Workload Identity Federation (WIF) on Claude Platform takes this from environment variables in the pod's container spec:

```yaml
env:
  - name: ANTHROPIC_IDENTITY_TOKEN_FILE
    value: /var/run/secrets/anthropic.com/token
  - name: ANTHROPIC_FEDERATION_RULE_ID
    value: fdrl_...
  - name: ANTHROPIC_ORGANIZATION_ID
    value: 00000000-0000-0000-0000-000000000000
  - name: ANTHROPIC_SERVICE_ACCOUNT_ID
    value: svac_...
  - name: ANTHROPIC_WORKSPACE_ID
    value: wrkspc_...
```

The first variable is the path of the projected service account token. The next three give the federation rule that matches the token, the organization's UUID and the Anthropic service account. `ANTHROPIC_WORKSPACE_ID` is required when the rule covers multiple workspaces. With these set, `anthropic.Anthropic()` in the Python SDK reads them from the environment, reads the token from disk on every exchange, and refreshes the Anthropic access token automatically.